**`ulimit -u` and Claude Code self-hosted runners**

`ulimit -u` is a limit on processes and threads that you set in the shell or service that starts a Claude Code self-hosted runner, the process that executes cloud sessions inside your network. Its scope is the user ID: everything on the host that runs as the runner's user shares the same count. It isn't enforced for root, so it doesn't constrain a runner that runs as root. Self-hosted environments are in public beta on Team and Enterprise plans.